**How to receive one participant's camera feed over Zoom RTMS**

These steps follow the March 2026 notes in the manual WebSocket example of the partner-built Zoom plugin's RTMS skill (anthropics/knowledge-work-plugins). RTMS uses a signaling WebSocket for control messages and a media WebSocket for data, and this task touches both.

**1. Find out who has a camera to subscribe to.** Two events that were new at the time, PARTICIPANT_VIDEO_ON (value 8) and PARTICIPANT_VIDEO_OFF (value 9), tell the client which participants currently have subscribable camera streams. The example adds each `user_id` to a per-stream set on the first event and deletes it on the second.

**2. Prepare the video handshake.** Video parameters take `content_type` 3 (RAW_VIDEO), a `codec` of 5 for JPG, 6 for PNG or 7 for H.264, and a `resolution` of 1 (SD), 2 (HD), 3 (FHD) or 4 (QHD). The `fps` range is 1 to 30, capped at 5 for JPG and PNG. A `data_opt` of 3 means a single active speaker. For a specific person's camera, use `VIDEO_SINGLE_INDIVIDUAL_STREAM` in the video media handshake.

**3. Send the subscription on signaling.** VIDEO_SUBSCRIPTION_REQ is `msg_type` 28, and its response, VIDEO_SUBSCRIPTION_RESP, is 29.

```javascript
function subscribeToParticipantVideo(streamId, userId) {
  const signalingWs = signalingConnections.get(streamId);
  if (!signalingWs) return;

  signalingWs.send(JSON.stringify({
    msg_type: 28, // VIDEO_SUBSCRIPTION_REQ
    user_id: userId,
    subscribe: true,
    timestamp: Date.now()
  }));
}
```

Here `signalingConnections` maps each stream ID to its signaling socket.

**4. Plan for one feed.** As of those notes, RTMS supported only one individual participant video stream at a time. Calling the function with a second user ID replaces the first subscription instead of adding to it.